**Q: I assumed `cacheScope: "private"` on an MCP resource list means "never cache this". True?**

That's stricter than the rule. In the Model Context Protocol 2026-07-28 schema, `"cacheScope": "private"` on a `resources/list` result is analogous to HTTP `Cache-Control: private`. The response MAY be cached and reused, but only within the same authorization context.

The hard limit is on sharing: caches MUST NOT be shared across authorization contexts. A different access token, for example, requires a different cache. If your client holds two access tokens for a server, a private list fetched with the first one cannot be served for a request made with the second.